An engineering manager wonders whether her developers can stop reading security fixes now that a model writes them. Anthropic's guide "Using LLMs to secure source code" (May 27, 2026), about working with Claude Opus, says that while the model can write the patch, a human still needs to own it. Generated patches can fail in predictable ways: fixing the symptom instead of the root cause, blocking legitimate input, or removing access to a dependent service. The guide's aim is to validate each patch as much as possible so that human review takes less effort. Her developers can then concentrate on nuances the model might be unaware of, such as incoming changes or code style, with minimal review and updates needed.